**Q: I'm writing the program for our Claude Desktop status line and want to display session cost. Does it get that number? I'm not seeing it.**

It can, under one condition. Claude Desktop v5.1231.0 (2026-11-10) changed the managed key `sessionStatusLine` so that the program it runs also receives `cost.total_cost_usd`. The value is provided only while `inferenceModelPricingEnabled` is on.

If the field is missing, check two things: that the device runs v5.1231.0 or later, and that `inferenceModelPricingEnabled` is turned on in your configuration. Write the program so it still works when `cost.total_cost_usd` is absent, because devices with that key off won't send it.